**Q: I have embedding search and keyword search working separately for my RAG app. Do I have to pick one?**

No, you can use both at once. Claude Academy's "Claude with Amazon Bedrock" course teaches a hybrid search pipeline for retrieval-augmented generation (RAG), in which the user's question goes through two searches in parallel. One is semantic search, which uses vector embeddings. The other is lexical search, which uses BM25 to match keywords. The two result lists are then merged into a single ranking.

Each method contributes a different strength. Vector search brings semantic understanding of the question, while BM25 brings precise keyword matching. Combining them in one pipeline delivers more accurate results. Once both searches work independently, joining them this way is the next step.